The `email` query parameter of List Invites (`GET /v1/organizations/invites`) in the Claude API filters the organization's invites by the email address that each one was sent to. It is an optional string in email format. Matching works the same way as the `email` filter of the Users list: it is normalized and case-insensitive.

```bash
curl "https://api.anthropic.com/v1/organizations/invites?email=user@example.com" \
    -H 'anthropic-version: 2026-10-21' \
    -H "Authorization: Bearer $ANTHROPIC_API_KEY"
```